# Design note: how Claude Science isolates code on machines you control

Claude Science (beta) in Claude can run code on your hardware in four ways, and each protects your files to a different degree.

| Mode | Isolation | Team and Enterprise |
|---|---|---|
| Claude desktop app, default on a Mac or Windows PC | Virtual machine | Enterprise admin turns it on first |
| Directly on the computer | Less protection than the virtual machine | Admin must allow it |
| Remote control | Sandbox by default | Admin must turn it on |
| SSH | No sandbox for shell commands | On by default |

The desktop app runs code on a Mac, Linux computer, or Windows PC. On Mac and Windows, the virtual machine separates code from your other software and from files you haven't added, while still letting it read and save in folders added to the chat. Running directly gives up some of that protection in exchange for the computer's installed software, and is offered on Apple silicon Macs, Linux computers, and Windows 11 PCs.

Large files, large jobs, and GPU work call for a connected server or cluster. Remote control, the recommended connection, takes one command on the machine, and its sandbox restricts which files and sites code can reach. SSH connects from the Claude desktop app with your existing key and behaves as it did in the standalone Claude Science app. These two options aren't available to every Team and Enterprise organization yet. HIPAA organizations can't use remote control and have separate SSH steps.

Your own Apple silicon Mac or Linux computer can be connected like a server. Claude then handles large files in place and can use the GPU, with extra setup on a Mac. Windows users connect to Windows Subsystem for Linux (WSL).